Seeing `[overwritten]` in a Skills Cookbook download summary means that a file already existed and was replaced, since overwriting is the default behavior. A developer who wants to keep existing files sets `overwrite=False` to prevent the replacement. As skills/CLAUDE.md in the claude-cookbooks repository explains in its note on testing file downloads, this applies when downloading with the `download_all_files()` helper.

```python
from file_utils import extract_file_ids, download_all_files
```